**Subagents and forks in Claude Code**

A subagent in Claude Code works in its own context window, apart from your main conversation. It starts fresh, with one exception: a subagent that is a fork begins with a copy of your conversation so far. Fresh or forked, the subagent's tool calls stay out of your context. When the subagent finishes, Claude gets back a summary.